**Before trimming old messages, look for unfinished calls**

Code that trims a Claude Messages API conversation needs one extra test when async tools are in use: was any call still running at the point where the history was compacted? If so, the earlier messages stay, since the call needs them to go on accepting results, and they stay even once that call is over. If not, the normal rule holds and they can go. The point in question is the `compaction` block from compaction at a token threshold.